**A stream reader that quits before the agent finishes**

Not every idle event means that the turn is over. On a self-hosted Claude Managed Agents server, a session pauses if no worker takes a call such as `bash` for about 3 minutes, and it resumes once a worker runs the call. A reader modeled on the hosted Session event stream guide's first example would have closed the stream by then, since that example stops at any pause. Start instead from a loop that inspects each `session.status_idle` event and continues while `stop_reason.type` equals `requires_action`. Pauses for custom tool calls or confirmations still need an answer from your code.